A 3D-printing shop's quote bot has two habits its owner dislikes. It sometimes names a price from general knowledge instead of running the shop's pricing function, and the chat stalls for minutes while slicing software estimates print time.

Both have answers in the Messages API. Forced tool use makes Claude call a tool instead of answering directly. It can require some tool or one specific tool, so the developer forces the pricing tool on quote requests.

Async tools handle the slicer. The application answers the slow tool call right away, Claude keeps working (asking about color and material, for example), and the application sends the tool's result when the slicer has finished. One feature decides whether a tool gets called, and the other removes the wait for its result.